Nodes from only one Google Cloud project should be able to use a given Claude API federation rule: how is that enforced for a Google Kubernetes Engine (GKE) workload under Anthropic's Workload Identity Federation (WIF)? The workload fetches its Google identity token in full format, since the project pin applies to `format=full` tokens:

```text
GET http://metadata.google.internal/computeMetadata/v1/instance/service-accounts/default/identity?audience=https://api.anthropic.com&format=full
Metadata-Flavor: Google
```

The rule then compares the token's project ID claim with the project's name, as in `claims.google.compute_engine.project_id == "my-project"`. That comparison is added to the rule as a `condition`.